**Seeing `mcp_connection_failed_error`. Bad token?**

That error type isn't about the token. In Claude Managed Agents (beta), `mcp_connection_failed_error` appears on a `session.error` event and has two possible meanings.

The first is that the Model Context Protocol (MCP) server couldn't be reached. This covers network errors, timeouts, and HTTP failures unrelated to authentication. The second is that your organization has switched off the MCP connector, which an admin can do in the Claude Console.

Use the event's `mcp_server_name` to see which server is affected, then check whether it is reachable and whether the connector is still on. A rejected credential is reported under a separate type, `mcp_authentication_failed_error`.